Can this end customer expect service to continue or return? On Claude Platform, the answer depends on which enforcement action Anthropic opened on their user profile. If service is limited until the action ends, possibly with some requests still going through, the action is a restriction. If Anthropic has stopped serving them where the action applies, doesn't plan to resume there, set no end date and left them unable to clear it, the action is a ban.